Mailchimp's role in `marketing-monday`, the weekly growth briefing skill in Anthropic's Small Business plugin, is to supply the email channel: campaign analytics with revenue attribution and audience-growth numbers. Its `get_capabilities` call needs `user_request` and a `category`. The connector is read-only in this brief, so nothing is drafted or sent from it. Revenue that Mailchimp attributes to email is reported as that channel's own claim beside the platform and CRM (customer relationship management) numbers, never blended into one figure.